**Q: Action URL for a user profile, in Rust. Where's the method?**

It is one level below the user profiles resource in the Anthropic Rust SDK. Chain the accessors as `client.user_profiles().action_urls()` and call `create` with an `ActionUrlCreateParams` value. The SDK sends `POST /v1/user_profiles/{user_profile_id}/action_urls`, so the request is tied to one profile by its ID. Awaiting the call returns a `UserProfileActionUrl`. `create` is the only method on `action_urls()`. Take care not to confuse it with `client.user_profiles().create(UserProfileCreateParams)`, which creates the profile itself and returns a `UserProfile`.